Tomasz joined a logistics company's accounting team last week. His manager asked him to draft December's wage accrual with the team's new assistant tool, and he is staring at an empty prompt, unsure what to type.

The tool is the journal-entry skill in Anthropic's finance plugin, and its stated usage takes two arguments:

```
/je <type> <period>
```

The first, `type`, names the kind of journal entry and is one of five values: `ap-accrual` (goods or services received but not yet invoiced), `fixed-assets` (depreciation and amortization), `prepaid` (amortization of prepaid expenses), `payroll` (salaries, benefits, taxes and bonus accruals) or `revenue` (revenue recognition, including deferred revenue adjustments). The second, `period`, is the accounting period, written for example as `2024-12`, `2024-Q4` or `2024`. For December 2024 wages, Tomasz types:

```
/je payroll 2024-12
```